A logistics company runs its shipment-tracking assistant on Claude through Amazon Bedrock. The platform engineer has been asked to turn on Anthropic's enterprise safeguards for that traffic, and she has spent an afternoon clicking through the Claude Console looking for a switch or an access request.

She is looking in the wrong place. For Enterprise Frontier Safeguards (EFS) on Amazon Bedrock, which is in beta, both steps run through AWS: getting access and doing the setup. The Claude Console is not where a Bedrock customer does either one.

Her next move is to close the Console, obtain EFS access through AWS, and then work through AWS's setup guide at https://docs.aws.amazon.com/bedrock/latest/userguide/anthropic-efs-enterprise-data-controls.html. Part of that work is connecting the company's own Amazon S3 bucket, since EFS on Bedrock goes live only after that connection exists.